**Quick curl to check a Plugin's shares?**

*Just want something I can paste into a terminal.*

This calls List Plugin Shares in the Claude Plugins API, which is available to Claude Enterprise organizations without HIPAA readiness enabled:

```bash
curl https://api.anthropic.com/v1/organizations/plugins/$PLUGIN_ID/shares \
    -H 'anthropic-version: 2026-10-21' \
    -H "Authorization: Bearer $ANTHROPIC_API_KEY"
```

Set `PLUGIN_ID` to the ID of a member-owned Plugin, prefixed `plugin_`; an organization-owned Plugin returns 404. `ANTHROPIC_API_KEY` should hold an Admin API key with `read:plugins` or `read:org_audit`, or a Compliance Access Key with `read:compliance_org_data` while the Compliance API is enabled. The key goes in the `Authorization` header as a Bearer token. If it has no organization of its own, add the `organization_id` query parameter.